**"Where did this plugin come from?"**

A mobile developer notices a Claude Code plugin he doesn't remember adding and wants to know how it got onto his machine. Running `claude plugin list` answers that, because the human-readable output is grouped by the way each plugin loads:

* `Installed plugins:` holds what he installed from a marketplace.
* `Session-only plugins (--plugin-dir / --plugin-url):` holds plugins loaded by those flags in the same command.
* `Skills-directory plugins (.claude/skills/*):` holds plugins that Claude Code found in a skills directory.
* `Synced from claude.ai` holds plugins synced from his claude.ai account.
* `Built-in plugins:` holds plugins built into Claude Code, a group that requires v2.1.332 or later.

His mystery plugin sits under `Synced from claude.ai`, so it arrived through his account and not through a marketplace install.